**Adding a review step to a team's board**

A QA lead, Hana, wants her team's Linear board to have a stage for work waiting on testing. Before adding it she needs to see which stages already exist and what kind each one is.

Linear calls these stages workflow states. The linear-api skill reference in Anthropic's claude-tag-plugins repository shows how to read them through the Linear GraphQL API:

```graphql
{ team(id: "ENG") { states { nodes { id name type color position } } } }
```

Every state has a `type`, which is one of `backlog`, `unstarted`, `started`, `completed`, `canceled`, `triage` or `duplicate`. Hana adds her new stage with `workflowStateCreate(input: {teamId, name, type, color, position})`, passing the team's UUID as `teamId`, since that input does not accept the key. If she later wants to change the stage, she uses `workflowStateUpdate(id, input)`; to retire it, `workflowStateArchive(id)`.